**Q: The role listing call can fail with 400 for different reasons. Where do I read which one it was?**

Read `error.details.error_code` in the response body. For the Claude API's List RBAC Roles endpoint (`GET /v1/organizations/rbac_roles`, Claude Enterprise organizations only), that field holds the endpoint's specific codes, `organization_type_not_supported` and `parent_organization_required`. Both come with HTTP status 400, so the status alone can't separate them.

The first means the endpoint doesn't support the organization's type. The second means the organization belongs to no parent organization, which the endpoint requires. The endpoint can also return the API's general HTTP errors, so keep a fallback branch in your handler for failures that match neither code.